**Q: Can I get Claude to stream out tokens quicker? I set `speed` to `"fast"` and figured nothing else was needed.**

You may also need a header. The Claude API's optional `speed` parameter sets the inference speed mode for a request and takes `"standard"` or `"fast"`. The `"fast"` value enables high output-tokens-per-second inference:

```json
{"speed": "fast"}
```

Some models require the `fast-mode-2026-02-01` beta header when `speed` is `"fast"`. For those models, include that name in `anthropic-beta`:

```
anthropic-beta: fast-mode-2026-02-01
```

The requirement depends on the model, so check whether it applies to the one in your request. The beta `POST /v1/messages/count_tokens` endpoint accepts both the `speed` parameter and the `anthropic-beta` header.